Protecting workspaces on Claude Platform on AWS by denying `aws-external-anthropic:Delete*` misses the operation that matters. Workspaces support archiving only, with no hard delete, and a principal under that deny can still be allowed to send `POST /v1/organizations/workspaces/{id}/archive`. The IAM action for that request is `ArchiveWorkspace`. Denying it together with `CreateWorkspace` and `UpdateWorkspace` blocks all write routes under `/v1/organizations/workspaces`.